**Decision guide: which Select-tier Claude service partner fits the situation**

The five firms below appear with the Select tier label on the Claude Marketplace service partners page on claude.com. Each is matched to the situation its own listing addresses.

**Your teams already work in Atlassian, GitLab or AWS.** The Adaptavist Group connects Claude to tools such as these and helps enterprises get from AI experiments to governed, production use. Founded in 2005, it is a Select partner in the Claude Partner Network, is a Claude customer too, and says half the Fortune 500 are among those it serves.

**You are a high-growth company that needs software built.** 3Pillar Global offers technology consulting and full-lifecycle software development for such companies. It places itself where product engineering meets cognitive computing and delivers intelligent software, data and AI, and cloud solutions.

**You are a private equity sponsor, or you run finance at a portfolio company.** Accordion is a financial consulting firm that works with both groups.

**Your project involves Salesforce or Snowflake.** Accelerize360 Inc consults on the two. It helps businesses make use of trusted data and strengthen relationships with customers, through work that includes data innovation, customer segmentation and AI agents built on reliable data.

**You want a large IT service provider in Germany.** adesso SE counts itself among the country's largest, with more than 11,300 employees across the DACH region and Europe. The Anthropic partner says it brings together agentic software engineering built on Claude and 25+ years of industry expertise.